**Q: Deep into a long Claude Code session, my web searches show up in the conversation but seem to do nothing at all. Is something broken?**

One cause that looks exactly like this is the search limit. An interactive Claude Code terminal session allows 200 WebSearch calls. While the session is at that limit, searches still appear in the conversation, but as calls that did nothing.

Claude Code also tells Claude to carry on with the information it has already gathered and to say so in its answer, so check the reply for that note. To get more searches, raise the cap with `CLAUDE_CODE_MAX_WEB_SEARCHES_PER_SESSION`, wait for the limit to refill (Claude Code v2.1.290 or later), or start a new conversation with `/clear`.